**Which model ID can go in a request that carries tools?**

Before attaching your own tools to a Claude request, check the model against the supported set. Among the 4.x models, `claude-haiku-4-5-20251001`, `claude-opus-4-5-20251101`, `claude-opus-4-6`, `claude-sonnet-4-6`, `claude-opus-4-7` and `claude-opus-4-8` qualify. The 5.x entries are `claude-fable-5`, `claude-fable-5-1`, `claude-fable-5-2`, `claude-mythos-5`, `claude-mythos-5-1`, `claude-mythos-5-2`, `claude-opus-5`, `claude-opus-5-5`, `claude-opus-5-6`, `claude-sonnet-5`, `claude-sonnet-5-5`, `claude-sonnet-5-6` and `claude-haiku-5-5`. One more, `claude-mythos-preview`, has no version number in its identifier. Together these are the models that support tool definitions on Claude Platform.